Checking sub-features one at a time for HIPAA eligibility gives the same answer throughout Claude Managed Agents (beta): not eligible. The status is set for the product as a whole and reaches every sub-feature in it. That includes webhooks, which send events such as `session.status_run_started` to a registered endpoint, on the Claude API as well as on Claude Platform on AWS.